**Q: My uplift came back PARTLY PROVEN even though `BASELINE.md` has a table of the old test results. What's missing?**

Probably measured evidence. For an uplift, a move to a newer version of the same technology, the code-modernization plugin's `modernize-verify` command for Claude Code counts the numbers in `BASELINE.md` only when a file backs them. That file can be a per-test result file (JUnit or `.trx` XML), a per-test JSON map such as `{"<test id>": "PASS"}`, or a raw runner log with a summary line. It must be kept in `analysis/$system/baseline/` (`$system` is the system name) or named on a `BASELINE.md` line starting with `Recorded:` or `Machine-readable:`. A hand-typed table or a file of bare counts earns only PARTLY PROVEN. If the old results were never saved, the suite is re-run from a scratch copy of `legacy/$system`.